Yusra leads a front-end team and wrote a file of custom security patterns for Claude Code to apply to its edits. She saved it as `.claude/security-patterns.yaml` and checked it in. On a colleague's laptop her rules have no effect, and she has started pasting them into chat as reminders.

Her rules are read by the security-guidance plugin, which has Claude review its own code changes for vulnerabilities. That plugin ignores `security-patterns.yaml` when PyYAML is not importable, so a machine whose Python cannot import that library never loads the file, even when it sits in the right place.

The fix is to use `security-patterns.json` instead of the YAML file. Yusra rewrites her patterns in JSON under that name and drops the chat reminders. If a review layer still appears to skip, the plugin's runtime diagnostics are in `~/.claude/security/log.txt`.